**What to upgrade before using async tools**

*Our dependencies have been pinned for a while. Planning to try async tools in Claude Managed Agents so that the agent can keep working during tool calls. What needs bumping first?*

Check two things.

1. **Whatever creates the session.** Use the latest version of your SDK or of the `ant` CLI. An older version doesn't have the `async_tools` field.
2. **Whatever serves the tool calls.** If `EnvironmentWorker` or the session tool runner answers the calls for you, update it before you use async tools.

The second item is easy to miss when session creation and tool serving live in separate services, so upgrade the one serving calls before you create any session with async tools enabled.